While some devices still run an older Claude Desktop on 3P, tool permissions for a plugin's MCP server need to live in two places. The older version reads them from `orgPluginSettings` and discards any `managedMcpServers` entry whose `transport` is `policy-only`. Mirror the permissions in both until every device has updated, and during that period avoid shipping a `managedMcpServers` list that contains nothing but `policy-only` entries.